Jonas is building a bridge between his cycling club's chat service and Claude Code. He knows to accept only approved senders, but he is unsure how the first names get onto that list, and he would like working code to read.

His bridge is a Claude Code channel, an MCP server that pushes messages into a session. Channels are in research preview, and Team and Enterprise organizations must explicitly enable them.

Two channels included in the preview face the same problem. The Telegram and Discord channels gate direct messages on a sender allowlist, letting through only listed senders, and they bootstrap that list by pairing. Either implementation shows the full pairing flow. Both live in the `anthropics/claude-plugins-official` GitHub repository, under `external_plugins/telegram` and `external_plugins/discord`:

- https://github.com/anthropics/claude-plugins-official/tree/main/external_plugins/telegram
- https://github.com/anthropics/claude-plugins-official/tree/main/external_plugins/discord